`toolsListChanged`, `promptsListChanged` and `resourcesListChanged` are boolean fields of the `SubscriptionFilter` that a Model Context Protocol (MCP) client sends in a `subscriptions/listen` request under version 2026-07-28. Each one, when true, opts the client in to one notification. `toolsListChanged` selects `notifications/tools/list_changed`, `promptsListChanged` selects `notifications/prompts/list_changed`, and `resourcesListChanged` selects `notifications/resources/list_changed`. This filter turns on all three:

```json
"notifications": {
  "toolsListChanged": true,
  "promptsListChanged": true,
  "resourcesListChanged": true
}
```